**Denied, yet executed: check how old your SDK is**

A call marked as denied can still be executed if outdated SDK code is the thing running your custom tools. In Claude Managed Agents, which is in beta, custom tools execute on your side, and both tool runners and environment workers from older releases are able to run denied calls. The order of work follows from that. Upgrade to the latest version of the SDK, and only then add `permission_policy` to the custom tool's definition.